# Decision guide: should this MCP server go at user scope in Claude Code?

`claude mcp add-json <name> '<json>'` adds an MCP server to Claude Code from a JSON configuration, which must match the MCP server configuration schema and be escaped correctly in your shell. Passing `--scope user` puts the server in your user configuration instead of the project-specific one:

```bash
claude mcp add-json --scope user weather-api '{"type":"http","url":"https://api.weather.com/mcp","headers":{"Authorization":"Bearer token"}}'
claude mcp get weather-api
```

Scope matters further when the server has a `headersHelper`, a shell command Claude Code runs to generate headers on each connection. Two questions help.

**Does the helper read a credential from an environment variable?** At user scope, Claude Code keeps credential variables such as `ANTHROPIC_API_KEY` in the helper's environment. The same holds at local scope, in managed MCP, for a claude.ai connector, for servers supplied by the SDK or `--mcp-config`, and for inline servers in agent files from `~/.claude/agents/`, from managed settings, or passed with `--agents`. A server in a project `.mcp.json` or a plugin loses them.

**Does the helper use a relative path?** At user scope the command runs in your configuration directory, which is `~/.claude` unless you set `CLAUDE_CONFIG_DIR`. A path such as `./headers.sh` resolves there, not in your project. Before v2.1.238 it resolved against the directory you started Claude Code in. A local-scope server's helper, by contrast, runs in the project directory the server is declared in.

If the script lives elsewhere, give it as an absolute path or put it on `PATH`.